The architecture in the Zoom plugin's guide "Backend Automation with Server-to-Server OAuth" has three layers in sequence. At the top is a cron job or backend service. Below it is a token cache kept in Redis, through which the service obtains its access token. At the bottom are the Zoom APIs, which the service calls with account-wide access. The Zoom plugin is a partner-built Claude plugin in anthropics/knowledge-work-plugins.